**After I logged in, Claude Code picked up MCP servers from claude.ai that I never configured locally. Is that normal, and can I stop it?**

That is the default: for logged-in users, Claude Code fetches claude.ai MCP (Model Context Protocol) servers. To stop the fetch, set the environment variable `ENABLE_CLAUDEAI_MCP_SERVERS` to `false`. On macOS, Linux or WSL:

```bash
export ENABLE_CLAUDEAI_MCP_SERVERS=false
claude
```

Watch the value here. Many Claude Code switches are `DISABLE_` variables that take `1`, while this one is an `ENABLE_` variable that you set to `false`. If you want to turn these servers off from a settings file, use the `disableClaudeAiConnectors` setting instead of the environment variable.